# Troubleshooting: the Compliance API setting is missing in Claude Enterprise

The Compliance API is the interface that an organization uses to pull its Claude activity feed events, chat data, and file content programmatically. When its setting seems to be absent in a Claude Enterprise organization, the usual explanations are role and organization structure.

**Symptom: Organization settings has no API page.**
Check your role. Admins do not see the Organization settings > API page at all.

**Symptom: the API page opens, but there is no Compliance API toggle.**
This is the expected view for an Owner. Owners can open the page, but the toggle is hidden from them because turning the API on or off belongs to the Primary Owner alone. Ask the Primary Owner to make the change.

**Symptom: your organization is linked to a parent organization, and it is unclear who enables the API.**
The decision sits with the parent. The Primary Owner of the parent organization enables the Compliance API, and that setting then applies to every linked organization, including yours.

**Symptom: the parent organization uses Centralized Management, and its staff are looking in Organization settings.**
For a parent enrolled in Centralized Management, the location and the role both change. A parent Owner turns the API on at admin.claude.com > API keys.

**Symptom: none of these cases fits.**
Confirm that the organization is eligible. The Compliance API is offered to Enterprise plan organizations and to Claude Platform customers in Claude chats. An organization on one of Anthropic's dedicated government deployments, such as Claude for Government, uses a separate Compliance API.